Putting a cost code on a Claude Enterprise project takes "Can edit" access to that project rather than an Owner role. The steps are to open the project, find Tags, click "Add tag," select the tag, and then pick or enter its value. An organization that doesn't want new projects created without a code can enforce it: an Owner changes the project tag's Projects setting to "Required," which makes users supply a value on new projects.